Shell's `read` works line by line, so streamed events from a Claude Managed Agents session (beta) are easiest to handle when each occupies one line with a few flat fields. A script can then pick values out with `jq`, where `$event` holds one line:

```sh
jq -r .type <<<"$event"
jq -r '.text // empty' <<<"$event"
jq -r '.err // "unknown"' <<<"$event"
```

Two flags on `ant beta:sessions:events stream` in Anthropic's `ant` CLI produce that shape: `--format jsonl` for one event per line, and `--transform '{type,text:content.#(type=="text").text,err:error.message}'` for the three fields.